**Q: Our gateway already works for Claude Desktop. What has to be done before Claude Code in the terminal can use it? Our sign-in flow is `broker`, if that matters.**

It does matter. For a gateway on the Enterprise Admin Console's **Connection** page, or an Amazon Bedrock proxy with **Identity provider sign-in (OIDC)** as the **Credential kind**, there are two steps:

1. If developers sign in through your identity provider, register the redirect URI for the terminal.
2. With the `broker` flow, Claude Code in the terminal can't use the gateway or proxy until you allow browser sign-in. Work through those steps now, but hold the last one, **Turn on both switches**, until you turn on sign-in from Claude Code.